**MCP Tasks on Claude Managed Agents: the beta announcement**

MCP Tasks became available in beta on Claude Managed Agents, as Anthropic announced on December 9, 2026. An MCP Task is a background job that an MCP server runs for a long call. It can last up to 24 hours, and the agent keeps working in the meantime. Anthropic published the news in the claude.com changelog with a Beta label.